**Continuing gateway sign-in when the Entra broker fails in Claude Desktop on 3P**

A device may lack the OS Microsoft Entra broker, or the broker may report a fault. Claude Desktop on third-party (3P) can then carry on in the system browser, and it stores whatever refresh token the identity provider returns. Device-checking Conditional Access policies can still refuse that browser sign-in. Preparation means registering redirect URIs for both the broker and browser flows and keeping `resource` unset. The switch is `browserFallback` in the deprecated, still functional `inferenceGatewayOidc` object.